Model Context Protocol, or MCP, standardizes the way applications supply context to large language models (LLMs), the kind of model Claude is based on. It is an open protocol, comparable to a USB-C port for AI applications, because it offers one unified way to connect AI models to different data sources and tools. With MCP, AI systems can access external resources in a standardized manner and maintain consistent context across interactions.